A small fintech team has provisioned a coding agent on Claude Platform with the Anthropic Terraform provider (`anthropics/anthropic`). To test it, a developer stitches together a session request in a script, one identifier at a time, and keeps forgetting a field.

A ready-made pattern exists in the `anthropics/terraform-provider-anthropic` GitHub repository. Its `managed-agents/coding-agent` example, under `examples`, renders the whole request body as a single Terraform output named `session_request`. In a configuration that defines that output, print it with:

```bash
terraform output -raw session_request
```

The printed body can be passed to the SDK's method for creating a session. This fits because sessions aren't resources in the provider: Terraform supplies the request's values, and the SDK call starts the session. The developer can follow the example's approach and drop the hand-assembly from the script.